**`ports` goes up to 65,535, so can Claude reach my HTTPS dashboard on 9443?**

*We run Claude Tag in an Anthropic-hosted environment, and 9443 is well inside the permitted range.*

No. The range of 1 to 65,535 describes what the `ports` field of a domain entry can list. It doesn't describe what an allow entry can open. In an environment that Anthropic hosts, an allow entry can't give Claude access to any of these:

- HTTPS on a port other than 443
- A non-HTTP protocol, such as SSH
- A private network address

Your dashboard falls under the first item, so an allow entry for port 9443 won't make it reachable there. If it sits on a private address, moving it to 443 doesn't help either. The Claude Tag API is in beta for Claude Enterprise organizations only.